The test suite for a freight-quoting tool leaves clutter behind after every run, so an engineer writes one generic teardown helper that calls `archive` on everything. It works for some objects and fails for others with a missing method.

The tool is built on Claude Managed Agents (beta), and removal methods differ by resource. Five resource types support both `delete` and `archive`: Environments, Sessions, Vaults, Credentials and Memory Stores. Four are `delete`-only: Session Resources, Files, Skills and Memories.

The helper needs to branch on type. In Python or TypeScript, a Memory Store can go through `client.beta.memory_stores.delete` or `client.beta.memory_stores.archive`, while an individual Memory inside it has only `client.beta.memory_stores.memories.delete`. Likewise a session accepts `client.beta.sessions.archive` or `client.beta.sessions.delete`, but its attached resources are removed only with `client.beta.sessions.resources.delete`.